**Q: I'm wiring up an HTTP client for reading eligibility lists from the Claude API. Which Anthropic-specific headers does that call take, and what values should I start from?**

Get Eligibility List (`GET /v1/user_profiles/eligibility_lists/{eligibility_list_id}`) is a beta endpoint that accepts three optional headers:

- `anthropic-version`, a string
- `anthropic-beta`, an array of AnthropicBeta values
- `anthropic-workspace-id`, a string

Anthropic's example requests for this endpoint send these two values, whether they go to the Claude API directly, Claude Platform on AWS or Google Cloud (Anthropic managed):

```
anthropic-version: 2026-10-21
anthropic-beta: platform-efs-attestation-2026-11-05
```

The Claude Platform on AWS example also sends `anthropic-workspace-id`. Whatever headers you set, the endpoint can be called only by platforms that Anthropic has approved for this.